An internal auditor reviewing a proposed close automation raises one concern. Invoices and statements arrive from outside suppliers, so what keeps a document of unknown origin away from the parts of the system that can reach the ledger or write files?

The Month-End Closer managed-agent template in Anthropic's repository anthropics/financial-services answers with three-tier isolation. It treats supporting invoices and vendor statements as untrusted, and it divides the work among three tiers:

1. `ledger-reader` is the only tier that touches the untrusted documents.
2. `rollforward` / Orchestrator does not touch them, and it holds the read-only internal-gl connector.
3. `poster` does not touch them either, and it holds the `Write` and `Edit` tools.

The auditor can check the separation tier by tier. The one tier exposed to outside documents has neither a connector nor a tool for writing, while the two tiers that have those abilities never handle the invoices or statements.